For months, the address where a parks department sends its Claude telemetry sat untouched. Today the administrator, Gwen, edits it slightly, and the save is refused over the host name, although a similar address was accepted before.

The cause is likely a breaking change in Claude for Government release 2026.09.11.1. The **Telemetry endpoint** setting on the Config page began checking its host name more strictly on save. An address that was already saved stays until the setting is next changed, so the stricter check first reached Gwen when she made her edit.

She should correct the host name and save again. An earlier breaking change, in release 2026.09.02.1, also made the setting refuse an address that products can't use, such as one with a password or a `?` query.